Credentials for MCP servers reach a Managed Agents session at creation time, by way of the vaults that hold them. A PHP developer lists those vaults in the `vaultIDs` argument of the beta method `$client->beta->sessions->create()`. One import is easy to get wrong: despite having "Agent" in its name, `BetaManagedAgentsAgentParams` lives in `Anthropic\Beta\Sessions` rather than `Anthropic\Beta\Agents`. Claude PHP SDK versions older than 1.0.0 additionally ask for `type:` on most `::with()` calls.

```php
use Anthropic\Beta\Sessions\BetaManagedAgentsAgentParams;

$agentRef = BetaManagedAgentsAgentParams::with(id: $agent->id, version: $agent->version);

$session = $client->beta->sessions->create(
    agent: $agentRef,
    environmentID: $environment->id,
    asyncTools: ['type' => 'enabled'],
    vaultIDs: [$vault->id],
);
```